**Q: In the Claude Cookbook RAG guide, how are final answers scored? What does the grader's output look like?**

The guide to retrieval augmented generation (RAG), published July 2, 2024, uses a judge model in its end-to-end evaluation. The recorded run used Claude 3.5 Sonnet as that judge. For each question, the judge compares the Generated Answer, which the RAG system produced, with the Correct Answer, which is the reference. It writes its reasoning in `<explanation>` tags and a true or false verdict in `<is_correct>` tags. A shortened example from the run looks like this:

```
<content>
<explanation>The Generated Answer is correct. ...</explanation>
<is_correct>true</is_correct>
</content>
```

Absolute scores will differ if you re-run the evaluation on current models.